**Worked Example: Two Overdue Customers in the invoice-chase Skill**

This example applies the rules of invoice-chase, the overdue-invoice reminder skill in Anthropic's Small Business plugin, to two hypothetical customers on March 21. The skill scores a customer `good-payer` for paying on time or early in ≥ 75% of invoices, `occasionally-late` for paying late in 25–50% (or having fewer than 3 invoices on record), and `repeat-late` for paying late in > 50%. A payment is on time if it was received on or before the due date.

**Customer A** paid 6 of 10 invoices late. That is 60%, so the score is `repeat-late` and the tone is Firm. Invoice 1042 for $1,200 was due March 1. The Firm template, `Past due notice: Invoice #[N] — $[amount] ([X] days overdue)`, becomes:

```
Past due notice: Invoice #1042 — $1,200 (20 days overdue)
```

A `good-payer` would have received the Gentle template, `Quick reminder: Invoice #[N] for $[amount]`. An `occasionally-late` customer would have received the Neutral one, `Following up: Invoice #[N] — $[amount] past due`.

**Customer B** paid 4 of 12 invoices late, about 33%, which scores `occasionally-late`. Two invoices are overdue: 1050 for $400, due March 5, and 1061 for $250, due March 15. The skill's consolidation rule combines them into a single email that lists each invoice by number, amount and due date, then states the combined total of $650. The tone is Neutral because the rule uses the customer's score and not the most overdue invoice's score.

Both emails contain the invoice number(s), total amount due, original due date, days overdue, and a payment link or instructions. Each makes one call to action, since two are never allowed.